Writing to a user's own artifact store does not touch M365 or another system of record, and the result is visible to nobody else until the user chooses to share it. On that basis, two writes in the Claude for Manufacturing plugin's overnight chain need no approval: publishing the Operations Command Center dashboard and recording its link on the Open work page's `## Dashboards` line. One reporting rule still binds Claude in `morning-plant-pulse`: it may claim the Open work page was saved only when `saved` came back ok during that same run.